Tom's longtime client finished the year behind the index that her account is measured against, and he is tempted to leave that news for the end of their annual review. The prep doc that he gets from `/pre-meeting`, a skill in Anthropic's Claude for Financial Advisors plugin, is ordered the other way. The skill tells Claude that if a portfolio trailed its benchmark, "that goes first", both in the Portfolio Review tables and at the top of Talking Points. The shortfall comes with an honest explanation and is not buried. The skill's stated reasoning is that "advisors lose trust by dodging it."

The Talking Points & Anticipated Questions part also lists likely client questions, especially about underperformance or markets, with suggested framing, so Tom has wording ready when she asks what happened.